**Reading `{"type": "service_account"}` in a thread's agent**

Seeing `{"type": "service_account"}` as the execution principal of a Managed Agents session thread's agent is what to expect when runs carry no customer-named principal. The value is never missing from an agent object of `type: "agent"` in the Claude API's beta sessions endpoints, so code does not need to handle its absence there. It was copied from the agent when the session was created. The field holding this principal is `execution_identity`, inside the thread's `agent`.